**The `claude.googleapis.com` URL for List Review Notices**

`claude.googleapis.com` is the host for the beta List Review Notices endpoint on Google Cloud (Anthropic managed). The endpoint lists Anthropic's compliance review notices to organizations, and it is reached at:

```
https://claude.googleapis.com/v1/projects/$ANTHROPIC_GOOGLE_CLOUD_PROJECT/locations/global/claudeOrganization/invoke/v1/compliance/review/notices
```

The Google Cloud project, supplied by `$ANTHROPIC_GOOGLE_CLOUD_PROJECT`, follows `projects/` in the path. The location segment is `global`, and the endpoint's own path, `/v1/compliance/review/notices`, comes after `claudeOrganization/invoke`.